A camping-gear retailer's developer is preparing test fixtures and wonders whether the event's class and category change when an admin withdraws a statement about a security control instead of making one. They do not.

These records are `org_security_control_attestation_updated` activities from Anthropic's Compliance API. Under the mapping to the Open Cybersecurity Schema Framework (OCSF) 1.6.0, every one of them carries two constants: `class_uid` `3004` (Entity Management) and `category_uid` `3` (Identity & Access Management). What follows the activity's `action` is `activity_id` and, through it, `type_uid`. A fixture for an `attested` activity includes these values:

```json
{
  "class_uid": 3004,
  "category_uid": 3,
  "activity_id": 1,
  "type_uid": 300401,
  "severity_id": 1
}
```

A fixture for `cleared` keeps `3004`, `3` and `severity_id` `1`, and uses `activity_id` `4` with `type_uid` `300404`.